**Someone handed me a model reply from our self-hosted Claude Managed Agents deployment and asked who triggered it. The session was deleted last week. Am I out of luck?**

Probably not. The server keeps a record of every model reply, for 45 days by default, and that record survives deletion of the session. An administrator can use it to identify the session and the people behind a given reply.

Don't expect to recover the conversation from it, since the record contains no conversation content. It holds IDs, and if you use single sign-on it also holds people's identifiers. Those identifiers can be email addresses.